If free storage shrinks in the days after a rollback of self-hosted Claude Managed Agents, one thing to remember is that idle sessions are keeping their `/workspace` files. That happens because the rollback procedure disables idle cleanup, with `dispatcher.retentionDays` set to `0` on Kubernetes or `CMA_SANDBOX_WORKSPACE_KEEP=0` on Docker Compose. The files stay for as long as cleanup remains disabled, which is the reason to keep an eye on the disk during that time.